**We buy Claude through a cloud provider. I assumed persistent memory for Managed Agents only worked on Anthropic's own API. Are we out of luck?**

Probably not, because memory stores reach beyond the Claude API. A memory store keeps an agent's information across Claude Managed Agents sessions, and the feature is offered in beta through the Managed Agents API on four platforms:

- Claude API
- Amazon Bedrock
- Claude Platform on AWS
- Claude Models on Google Cloud (Anthropic managed)

Details vary by platform. Memory store requests on Amazon Bedrock use the `managed-agents-2026-04-01` beta header, while the other three use `agent-memory-2026-07-22`. On Claude Platform on AWS and on Claude Models on Google Cloud (Anthropic managed), sessions on self-hosted environments can't use memory stores.